**Q: Compaction summary truncated on Claude Opus 5.6, `max_tokens` is 4096. Why?**

That limit is too low. With compaction, which is in beta, Claude Opus 5.6 writes long summaries, and a small `max_tokens` can cause a summary to be cut off or to be missing altogether.

Raise the limit on every request that can compact:

- Use at least 16,000 in general.
- Use at least 64,000 when effort is `xhigh` or `max`.

So an agent running Claude Opus 5.6 at the default `medium` effort needs 16,000 or more, while one at `max` effort needs 64,000 or more. The parameter is named `maxTokens` in the Java and PHP SDKs and `MaxTokens` in the C# and Go SDKs.